**Closing message after a corporate-legal quick start**

The cold-start-interview skill of Anthropic's corporate-legal plugin (anthropics/claude-for-legal) gives Claude a closing message for its quick start path, the abbreviated setup interview. Claude says the commands can be used right away and names the settings filled with defaults: materiality thresholds, disclosure schedule format and board-minutes format. It also adds a diagnostic hint: "When a skill's output feels off, that's usually a default you should tune — it'll tell you which."